**Detaching a resource from a running session**

A developer building a furniture-catalog assistant attached the wrong resource to an agent session and wants to take it off while keeping the session. The call uses the HTTP `DELETE` method, so he writes `sessions.delete` into his access notes.

That is the wrong permission. On Claude Models on Google Cloud (Anthropic managed), Google Cloud IAM checks `sessions.update` for this route:

```
DELETE /v1/sessions/{session_id}/resources/{resource_id}
```

The permission `sessions.delete` applies only to removing the whole session. The same `sessions.update` permission authorizes adding a resource (`POST /v1/sessions/{session_id}/resources`), changing one (`POST /v1/sessions/{session_id}/resources/{resource_id}`), updating the session (`POST /v1/sessions/{session_id}`) and sending events (`POST /v1/sessions/{session_id}/events`). It is held by `roles/claude.user` and `roles/claude.admin`. An identity with only `roles/claude.viewer` gets an HTTP 403 error on all of these routes.